Questions and Answers About Colorize Photos for Claude

**Which requests is the colorize-photos skill written for?**
The colorize-photos skill, part of the Colorize Photos plugin in the Claude marketplace, is described as being for use whenever someone asks for a colorized photo. Its description also lists related wordings, namely "photo colorizer," "colorize black and white photos" and "colorize old photos."

**What does the person receive?**
By the skill's own description, the colorized photo is delivered as a finished file.

**Where do the photos come from?**
They come from the person's MegaScenes library. Colorize Photos works on black and white photos in that library and returns them to color.

**Does the plugin include anything besides the skill?**
Yes. Colorize Photos has two included components. Alongside the colorize-photos skill there is a connector called Megascenes Colorize Photos, and the site it connects to is megascenes.com.

**What subjects does the listing mention?**
The marketplace listing names four: places, weddings, old portraits and family photos. A black and white wedding picture stored in a MegaScenes library is one example that fits the list, and so is an old portrait of a relative.

**Is the content of the picture supposed to change?**
According to the listing, the colorized version keeps the same people and the same composition as the black and white photo. That statement is the listing's own claim about the plugin's results.